**Connecting your computer to a cloud session**

Connecting a computer gives a Claude Code cloud session access to tools and files found only on that computer. Claude can, for example, run an Xcode build on your Mac, read the result, and carry on working in the cloud. The session itself stays in the cloud and reaches the computer through Claude Desktop. Leave the app open, because the session loses access to your tools and files otherwise. The feature is offered on Pro, Max, Ultra, and Team plans, in sessions you start yourself outside a project.